# Team style guide: five rules for reading Claude JSON outputs in Python

These rules apply to Python code that calls the Claude API with a JSON schema in `output_config`. They guard against `schema_enforcement_failed`, the stop reason that models later than Claude 5.5 can return for a response that doesn't match its schema.

**Rule 1. A 200 status proves nothing about the JSON.** This stop reason isn't an error. The status is 200, the signal is in `stop_reason` (the `message_delta` event on a stream), and `stop_details` is `None`. Amazon Bedrock, message threads, batch results and OpenAI SDK compatibility differ and need their own handling.

**Rule 2. Parse only at `end_turn`.**

```python
response = client.messages.create(
    model="claude-opus-5-6",
    max_tokens=1024,
    messages=[{"role": "user", "content": "Extract the name: John Smith wants a demo."}],
    output_config={"format": {"type": "json_schema", "schema": schema}},
)

if response.stop_reason == "end_turn":
    texts = [block.text for block in response.content if block.type == "text"]
    print(json.loads(texts[-1])["name"])
else:
    print(f"No usable output: {response.stop_reason}")
```

Here `schema` is an object schema with a required `name` string. The last `text` block is parsed, and any other stop reason is reported as unusable.

**Rule 3. Never index into a failed response.** Its `content` can be empty and its JSON missing or truncated, although the response is still billed.

**Rule 4. Wrap `client.messages.parse()`.** Truncated JSON makes it raise `pydantic.ValidationError`, and that error doesn't name the stop reason. When `content` has no `text` block, `parsed_output` is `None`. Catch the error and look at the stop reason before reading `parsed_output`, or use the `create()` pattern above.

**Rule 5. After a second failure, compare prompt and schema.** When a resent request stops with `schema_enforcement_failed` again, confirm that both ask for the same keys and values.